Marisa maintains the online ordering site for a small bakery chain, and nearly all of it is written in PHP. She works with Claude Code every day and wants it to have code intelligence and diagnostics for that language.

Anthropic publishes a plugin for this called php-lsp. It lives in the `plugins/php-lsp` folder of the `claude-plugins-official` GitHub repository, which is the home of Anthropic's own plugins and of the `claude-plugins-official` marketplace for Claude Code. The `/plugins` folder holds internal plugins that Anthropic develops and maintains.

The php-lsp plugin brings Intelephense, a PHP language server, to Claude Code, and that server provides the code intelligence and diagnostics. Marisa also has to install Intelephense itself, for example with npm:

```bash
npm install -g intelephense
```